# Exercises: diagnosing low accuracy in Claude API applications

**Exercise 1.** An application places a 1,862-row CSV directly in the prompt and asks Claude Sonnet 5 aggregate questions about it. What accuracy did Anthropic record for this design, and what alternative was tested beside it?

*Answer.* On 25 questions with exact-match grading, run August 19, 2026, the three in-context runs got 6, 7, and 7 correct, for a mean of 26.7%. The conditions matter: thinking was disabled because the in-context setup cannot complete at the default, output was capped at 4,000 tokens, and prompt caching was off. The alternative design sends the CSV through the Files API and uses the `code_execution_20260120` tool.

**Exercise 2.** A support bot on Claude Opus 5 still runs a prompt written for an older model. It contains a homemade scratchpad and two rules that conflict. Which edits should help accuracy?

*Answer.* Remove both, and remove the retired thinking setting if it is present. In Anthropic's August 2026 evaluation of 44 deterministically graded support tickets, each of those three removals gave back 7 to 11 points of accuracy on Claude Opus 5.

**Exercise 3.** A manager asks whether cleaning up a Claude Opus 4.8 prompt trades quality for savings on Claude Opus 5. Reply with evidence.

*Answer.* In the same 44-ticket evaluation, both measures improved. After the audit, which removed the patterns left over from the older model, Claude Opus 5 cost 14% less per ticket and resolved 97% of tickets correctly instead of 92%. State the uncertainty as well: the 95% confidence interval on the accuracy gain is 3 to 8 points.